`onCameraControlRequestResult` and `onCameraControlRequestReceived` are the camera control callbacks of `IZoomVideoSDKDelegate`, the session event interface in the Zoom Video SDK for Linux. The result callback takes a user and `bool isApproved`, and the received callback takes a user, a request type and a handler. The partner-built Zoom plugin's API reference (anthropics/knowledge-work-plugins) lists `onMultiCameraStreamStatusChanged` separately, with a status, a user and a raw data pipe.

```cpp
virtual void onCameraControlRequestResult(IZoomVideoSDKUser* pUser, bool isApproved) = 0;
virtual void onCameraControlRequestReceived(IZoomVideoSDKUser* pUser,
                                           ZoomVideoSDKCameraControlRequestType requestType,
                                           IZoomVideoSDKCameraControlRequestHandler* handler) = 0;
virtual void onMultiCameraStreamStatusChanged(ZoomVideoSDKMultiCameraStreamStatus status,
                                             IZoomVideoSDKUser* pUser,
                                             IZoomVideoSDKRawDataPipe* pVideoPipe) = 0;
```